A private-offer discount on Claude Platform on AWS is never retroactive: it counts from the moment the offer is accepted, and earlier usage stays undiscounted. When a move from an existing Anthropic organization involves a private offer, finish signing up before the offer is accepted. Customers who have an Amazon Bedrock private offer should reach their Anthropic or AWS account representative ahead of sign-up, so that the discount covers their first request.